`expires_in_seconds` accepts whole numbers only, from 3,600 (1 hour) up to 7,776,000 (90 days). It is passed to `client.files.upload` in the Claude TypeScript SDK and fixes when a Files API file expires, with the count starting at the upload. The value can't be changed later. Messages that reference the file fail once it has expired, and the setting is not a guaranteed-deletion control.

```typescript
const temporary = await client.files.upload({
  file: await toFile(fs.createReadStream("report.pdf"), undefined, {
    type: "application/pdf",
  }),
  expires_in_seconds: 86400,
});
```